Toward the end of the year, a client phones Ruth to ask whether the funds in her account are likely to pay out capital gains. Ruth wants to see how exposed the portfolio is and which dates matter.

The BlackRock Advisor Center plugin for Claude has a skill named `tax-and-capital-gains-analysis` for this question. It analyses capital gains distribution exposure for a saved portfolio, household or model, drawing on Advisor Center analytics. The output is one section rendered inline in the chat, and it includes estimate status and distribution cut-offs. Ruth can ask for the analysis on the client's saved portfolio and read that single section in the conversation before she returns the call.